**Claude Code and Claude for Microsoft 365 availability switches**

The "Claude Code" and "Claude for Microsoft 365" switches sit under Config > Product availability in Claude for Government. Release 2026.09.10.1 changed them so that turning a product off takes effect at once for members already signed in to it, instead of waiting for the product to re-read its settings. The release also made the sign-in page tell a member who signs in to Claude for Microsoft 365 while it is off that the product is off.